**We run our own model gateway in front of Claude, and our self-hosted Claude Managed Agents server has `inference.provider` set to `gateway`. Does a model released after our server version need any special handling?**

It needs the same handling as any other model behind your gateway: add it to `model_map` in the server's settings. Under the `gateway` provider, every model goes into `model_map`, whether it's older or newer than the server's release.

Don't confuse that setting with `model_id_overrides`, which is where a newer model goes under the `vertex` and `foundry` providers. After you edit `model_map`, restart your servers. Note also that `system.message` events are off by default for a newer model under every provider, including `gateway`.